The head of a development team is about to trial an AI engineer and must tell her director how they will judge whether it worked. She wonders what the vendors themselves count as a win. Scott Wu, CEO of Cognition, gave his definition for Devin, Cognition's AI software engineer, in a Q&A with Anthropic: "a well-scoped ticket comes in, the agent ships it, the PR gets merged." A PR, or pull request, is a proposed code change submitted for merging into the codebase. Wu called this sequence the bar that customers hold Cognition to. It has a condition at the start, that the ticket is well scoped, and a checkable result at the end, that the PR is merged.